**`message` in a prefill 400 error**

`message` is the part of a Claude API 400 error that states the cause. It matters for prefills, which are `assistant` texts placed last in `messages`, because Claude 4.5 and earlier models reject a prefilled request with the same status code for two different reasons. One reason is that the prefill ends with whitespace. The other is that the request also sets `output_config.format`, the structured outputs setting. In both cases `message` says which problem occurred.